**Q: My understanding is that if I ask Claude for an edit from inside an artifact, it overwrites what was there and I'm stuck with the result. Correct?**

No, that is mistaken. In the beta for asking Claude from inside an artifact, announced on November 30, 2026, each edit saves as a new version of the artifact. If you dislike the result, you can reverse the edit with Undo. Suppose you select the Claude icon in the corner of an eligible artifact that you can edit and ask for a shorter heading. That change is saved as its own version, and Undo takes it back.